`run`, `checkpoint` and `events FILE` are the checking commands of `axt-verify`, which verifies Anthropic's Access Transparency transparency log (beta). `run` carries out the whole check and belongs on a schedule, daily at minimum, with hourly being reasonable. `checkpoint` stops after verifying the latest signed checkpoint, the log's signed commitment to its entries, and proving the log only grew by appending. `events FILE` proves that events you already possess are still committed in the log, and it does so without reading the Compliance API Activity Feed or touching the state file.